**How long can our Claude workspace ride out an Azure Key Vault outage?**

We hold the encryption key for the workspace ourselves, and I'd like to know how much slack we have when the vault is unreachable but the key itself is fine.

**Answer:** Up to an hour. On Claude Platform, when the key management service holding your customer-managed key (CMEK) can't be reached, requests can keep succeeding for up to an hour, and after that requests to the workspace fail. An hour is the upper bound, so don't count on all of it. The fix is to restore access to your key management service.

The same behavior covers AWS KMS and Google Cloud KMS. CMEK access is through Enterprise Frontier Safeguards (beta) or Enterprise Data Controls.